**Restricted capability messages on Claude Enterprise plans**

A restricted capability appears greyed out or hidden, and its message depends on the reason. When the feature is disabled at the organization level, the member sees "This feature is disabled for your organization." When the member's custom roles don't grant the feature, the member sees "Contact your admin to request access to this feature." Capabilities are Claude's built-in features, such as chat, Claude Cowork, Claude Code, and web search.